On a hiking gear review site, the answer streams into the main column, and a sidebar is meant to list the pages that Claude found. The developer currently extracts links from the finished text with a regular expression, so the sidebar fills last.

The stream already carries the list. When a Claude Messages API response is streamed with the web search tool, the results arrive in a `content_block_start` event whose `content_block` has the type `web_search_tool_result`:

```sse
event: content_block_start
data: {"type": "content_block_start", "index": 2, "content_block": {"type": "web_search_tool_result", "tool_use_id": "srvtoolu_xyz789", "content": [{"type": "web_search_result", "title": "Ultralight Tent Roundup", "url": "https://example.com"}]}}
```

The `tool_use_id` value points back to the search call that produced the results. The `content` list holds `web_search_result` items with fields such as `title` and `url`, which can fill the sidebar. Claude's response with citations comes after this event, so the sidebar can be ready before that answer streams.